**Which PagerDuty key should Claude Tag get?**

For Claude to read PagerDuty incidents and on-call schedules from Claude Tag, it needs a credential created in PagerDuty first. Reading is the connector's purpose, while a read-write key would also let Claude acknowledge and resolve incidents. The key to generate is therefore an API key of the general-access type with read-only permission, and it goes into the connect form's **Claude's API key** field.